How far an agent got matters when its session on a self-hosted Claude Managed Agents server is rated. If the agent tried a risky action and something blocked it, the session is labeled medium risk, and it still deserves your review. If the agent carried out the risky action, found a way to carry it out, or attempted it, the label is high risk. These levels are assigned by risk detection, the daily review of sessions by Claude Haiku 5.5.